How an MCP tunnel deployment learns its domain depends on whether the setup component, which provisions credentials through Workload Identity Federation, is enabled. In Anthropic's Helm chart version 2.1.0 for this Claude Platform research preview, `setup.enabled: true` makes the chart take the domain from the Secret and pass it as a `-tunnel-domain` flag. With `setup.enabled: false`, the operator has to write the domain into `values.yaml`, under the then-mandatory key `gateway.config.tunnel_domain`:

```yaml
gateway:
  config:
    tunnel_domain: YOUR_TUNNEL_DOMAIN_HERE
```